**What `truncate_output` returns in each case**

`truncate_output` has two possible results. This Python helper, written for applications implementing the Claude API bash tool (`bash_20250124`), splits command output on `"\n"` and counts the lines. At or below `max_lines` (default 100), the output comes back unchanged. Above it, the first `max_lines` lines come back with a note stating the total line count. Truncating prevents token limit issues.

```python
def truncate_output(output, max_lines=100):
    lines = output.split("\n")
    if len(lines) > max_lines:
        truncated = "\n".join(lines[:max_lines])
        return f"{truncated}\n\n... Output truncated ({len(lines)} total lines) ..."
    return output
```